# Case study: tracing a failing tool through a multiagent session

On a Tuesday afternoon, Priya, who holds the Developer role in her team's workspace, was asked why a research agent built on Claude Managed Agents (beta) had returned a thin report. The run was a multiagent session, meaning that several threads had worked within it. She opened it in the Claude Console session viewer, which Developers and Admins can access.

Her first stop was the Tools tab of the Inspector, the viewer's side panel. That tab lists the tools configured for the session's agents, each with a call count, failures and median duration. One tool showed four failures in nine calls. Selecting it listed those calls, and she jumped from one of them into the transcript.

The transcript groups the conversation by model request, so the thinking, the tool call's inputs and its result sat together. The inputs were malformed. To see what had come before, she zoomed the timeline minimap, an overview of activity over time that gives each thread its own lane. Selecting a lane switched the view to that thread, and selecting a mark took her to its event.

For exact payloads she used the Events tab, which lists every raw event on the current thread in the order the server sent it and shows the JSON of whichever one is selected. The Threads tab gave her that thread's status, context size and cost, and selecting it revealed the agent, model and context usage.

She finished by downloading the transcript's events as JSON and sending the tool's owner the session URL with `?event={event_id}` appended, filled in with the failing call's event ID so that the session would open at that event.